# Parallel Search: A Web Research Plugin for Claude

Parallel Search is a plugin in the Claude marketplace, listed at claude.com/marketplace/plugins/parallel-search, that can be added to Claude. It provides three kinds of web work: web search, web research, and web scraping of public pages.

The marketplace listing names several jobs that the plugin is meant for. A user can fact-check a claim, find sources, or extract quotes from API documentation. The plugin can also produce deep research reports, and the listing says these reports carry citations to original sources.

Day-to-day use comes down to searching the web, reading specific pages, and comparing sources side by side. The listing suggests Parallel for company research, for image search, and for a web research report with citations.

These abilities reach Claude as tools, and the listing names twelve of them. Four begin with a general web prefix: `web_search`, `web_fetch`, `web_research` and `web_decisions`. Two carry "vertical" in their names, `find_verticals` and `search_vertical`. The set also includes `image_search` and `send_feedback`, and it ends with four monitoring tools: `web_monitor_create`, `web_monitor_list`, `web_monitor_events` and `web_monitor_cancel`. Not every user will necessarily see all twelve, because the listing states that tool availability varies by account and client.